Three routes lead to a dev container that has the Node.js and npm needed for installing the Claude Code CLI. A project can start from a base image that already includes Node.js, it can list the Node.js feature in `devcontainer.json`, or it can rely on a best-effort automatic installation attempt. Any one of them addresses the requirement of `claude-code`, the Dev Container Feature from anthropics/devcontainer-features, which needs both Node.js and npm in the container.